**Which requests are worth streaming?**

*Beginner question. My app makes some Claude API calls that a person reads on screen. What does streaming actually buy me for those?*

An earlier start for the reader. Without streaming, the person waits until the last piece of output is done before seeing any of it. With streaming, they begin at the first visible output and read while the rest is written. That is why it fits user-facing requests, where someone is waiting on the text.

Expect the wait to feel shorter rather than to shrink much overall. One caveat applies when the model thinks first: the stream can still open with seconds of nothing, and the `display` field on the thinking configuration decides what appears during that phase.